**Q: I'm bundling Anthropic Sandbox Runtime into my own app. Where does its Java proxy agent come from, and what happens if my bundle leaves it out?**

The agent, which points JVM tools at the sandbox proxy on macOS and Linux, ships in the npm package as `vendor/java-proxy-agent/srt-proxy-agent.jar`. Its code lives in `vendor/java-proxy-agent-src/`, and the release workflow builds the jar. A local build needs JDK 17 or later:

```bash
npm run build:java-agent
```

If srt does not find the jar, it leaves `JAVA_TOOL_OPTIONS` (the variable it uses to inject the agent) alone, and JVMs behave as before, without the agent's proxy setup. As a bundler, you can point srt at your own copy of the jar with `javaAgentJarPath`.